At week eight, 57% of one group of students remained active against 37% of all users of the Notability app, and one week in, the return rate was 85% against a baseline of 58%. The group was the users of Notability Learn, the app's Claude-based study tool, measured in an April 2026 cohort. Notability's Matt Todd qualified the comparison, saying that these students are "already more motivated than the average note-opener."